**Design note: modeling effort availability on Google Cloud and Claude Platform on AWS**

Our service picks a platform, an API and a Claude model, then sets effort, the control over how many tokens a response uses. This note explains how we store which combinations are listed as available.

**One list can serve several entries.** Claude Models on Google Cloud (Anthropic managed) supports effort in the Messages API and in Managed Agents with no difference in models. The eighteen are Claude Haiku 5.5; Claude Sonnet 4.6, 5, 5.5 and 5.6; Claude Opus 4.5, 4.6, 4.7, 4.8, 5, 5.5 and 5.6; Claude Fable 5, 5.1 and 5.2; and Claude Mythos 5, 5.1 and 5.2. Claude Models on Google Cloud (Google managed) and Microsoft Foundry (hosted on Anthropic) name those same eighteen, but for the Messages API alone.

**Claude Platform on AWS needs its own list.** It also treats both APIs alike, and its fifteen models are the eighteen above minus all three Claude Mythos versions.

**The API is a separate key.** We record Managed Agents effort for the Claude API and for three other platforms: Amazon Bedrock, Claude Platform on AWS and the Anthropic managed Google Cloud offering. The Google managed offering, Amazon Bedrock (bedrock-runtime) and both Microsoft Foundry hostings get a Messages API entry only. The field differs too: `output_config.effort` on a Messages API request, versus `effort` on the agent's model object or a session's model override.

**Data handling is a short record.** Zero data retention status is eligible, subject to restrictions for Covered Models. HIPAA status is eligible. The applicable endpoint is `/v1/messages` with `effort`.